*So which is it, parallel or sequential? Three scripts in my Claude Managed Agents session append to one report file, and with async tools I can't tell what ordering to expect.*

Design for both. Under async tools (Managed Agents beta, header `managed-agents-2026-04-01`), calls can run at the same time, and changing the same files doesn't prevent that. Your three appends could overlap.

They could also run one after another, since the API makes no guarantee that any two calls overlap. Two designs are therefore unsafe: one that expects writes to a shared file to take turns, and one where a call needs a second call to be running alongside it in order to finish.